Among the errors specific to creating a Message Batch on the Claude API, one is paired with HTTP status 403. If `POST /v1/messages/batches` answers with a 403, look inside the response body at `error.details.error_code`: the endpoint-specific code for that status is `linked_billing_required`. The call can also produce the general HTTP errors common to all API methods, so confirm the code in the body before acting on the status.